An IT helpdesk agent runs shell commands inside the company network without trouble, yet it can't reach the private MCP server in front of the internal ticket system. The developer assumed both used the same network path.

In a Claude Managed Agents (beta) self-hosted sandbox, they don't. Bash tools, file tools, and custom tools served by the worker, the program you run to execute tool calls, operate inside your network. The connection to the agent's MCP servers is made by Anthropic, not by the worker.

An MCP tunnel is the way to reach a private server like this one, and it works with either a cloud environment or a self-hosted sandbox. MCP tunnels are in research preview, need an access request, and are available only on the Claude API.